The "Think more ambitiously" exercise in AI Fluency for Scientists (beta), a Claude Academy course, continues after Claude proposes more ambitious versions of an experiment. The learner reads the response and imagines that someone they work with suggested the ideas. They consider what they would push back on and what they like, give that feedback to Claude, and then see what it says.